**Textbook passage: what a developer controls about thinking between tool calls**

An agent that follows its opening plan to the end can miss what its tools reveal along the way. Interleaved thinking on Claude Platform addresses this: once a tool returns, Claude can reason about the result and adjust before it makes another call or answers. The feature is a component of adaptive thinking, under which Claude determines when a result deserves more thought.

Whether the feature is active is not a choice in Managed Agents. That product sets adaptive thinking on its own, so interleaved thinking is always on for the models that it lists, such as Claude Opus 5.5 and Claude Sonnet 5.

The amount of reflection is open to influence. Suppose that Claude Opus 5.5 reads a supplier record and hurries to the next lookup. The developer can raise effort, or can add an instruction to the system prompt, for example: "After each tool result, reflect on what it shows and plan your next step before you act."

Editing the conversation history carries a caching consequence. Without interleaving, Claude thinks once, at the start of its turn. With it, additional thinking blocks lie between the tool results, and clearing or dropping one of them invalidates more of the cache.

Model choice sets the outer boundary, because only select models offer interleaved thinking, some as available and some in beta. On data handling, the feature is eligible for both HIPAA readiness and zero data retention at the `/v1/messages` endpoint. The zero data retention eligibility comes with restrictions for Covered Models.